**Should my client retry when it sees "too complex for compilation"?**

*Our error handler retries anything mentioning compilation. Is that right for this Claude structured outputs error?*

Handle this one separately. The Claude API compiles the JSON schemas in a request, and it applies internal limits to the size of the result. A request beyond those limits gets a 400 error with the message `Schema is too complex for compilation.` It tells you that the combined complexity of the schemas in that request is more than can be efficiently compiled. The fix is to reduce the complexity. Optional parameters, union types, nested objects and the number of tools all contribute.

Retrying later is the advice for other errors: the 429 `rate_limit_error` and 529 `overloaded_error` that JSON output schemas can return. Some limits differ on Claude 5.5 and earlier models.